**The cache-aware rolling buffer pattern: `keep_n` and `interval`**

The cache-aware rolling buffer is a screenshot-pruning pattern that Anthropic says it has tested for Claude computer use agents, described in its May 13, 2026 best-practices article. It keeps the most recent `keep_n` screenshots at full resolution. Once the total screenshot count exceeds `keep_n + interval`, it replaces the oldest `interval` screenshots with placeholders in a single pass. Between those pruning events the message array is byte-identical across turns, which lets cache breakpoints keep hitting.